Lena volunteers as the web person for a community theatre and has inherited an MCP server that lets Claude look up rehearsal times. The previous maintainer's note says only that Claude can talk to the server "either by launching it or by address." She wants the proper terms before she changes anything.

MCP's word for how an app and an MCP server exchange messages is the transport, and MCP has two main ones. The first is stdio, short for standard input and output: Claude Code starts the server on your computer for each session, and only you can use it. The second is Streamable HTTP: you start the server yourself, and an app connects to it at a URL. Lena's choice depends on who needs access, since Streamable HTTP on a hosting service lets many people use the server.